**Q: Is there an "In progress" or "Not applicable" value for a Security posture attestation?**

Neither is among the values. An attestation on the Security posture page in claude.ai records how your organization stands on a security control, and its value is one of three:

* Completed
* Accepted risk
* Failed

Anthropic stores the value as one of the attestation's fields, together with details such as the control it applies to, when the attestation was made, any end date, and the account of the person who attested. If the page asked a question during attestation, the written answer is stored as a second part, called the comment.